A community manager at a software company is skeptical that agents have anything to offer outside engineering, and before proposing a project she wants to see one running on work like hers.

The on-demand webinar "How Warp builds self improving agents on Claude", on claude.com, includes live demos of two of Warp's agents. One is Warp's PR review agent. The other is the social listening bot that Warp uses to bring agentic workflows into community management, which is the demo closest to her job. Both appear as part of a technical look at self-improvement loops, where human feedback is captured and turned into updates to an agent's skills. Warp founder and CEO Zach Lloyd presents alongside Anthropic's Applied AI team, so she can also share it with an engineering colleague.